A librarian at a health plan needs direct links to Medicaid handbooks for Pennsylvania and Wisconsin, but neither state's main page gives her a usable list. The state Medicaid policy checklist in the fraud-detection skill of Anthropic's anthropics/healthcare repository records a workaround for each.

For Pennsylvania, the index link list was broken on the new pa.gov site, so the PROMISe handbooks and per-provider-type billing-guide PDFs were found through a `site:` search. Wisconsin's ForwardHealth Online Handbook is a portal app with an AMA license click-through and no static index. Its per-section archival PDFs, though, are at `/kw/pdf/<slug>.pdf`. In both states, the checklist notes that curl, the command-line download tool, succeeds with no login.